Two questions decide which Python loop a Claude Managed Agents client serving real users should be built on: can a tool call require approval, and can one last longer than 325 seconds? A yes to either means that the simple one-pass streaming loop is the wrong base, and the developer should begin from the async reference custom tool loop.